**Reading a Plugin Listing: Convertfile in the Claude Marketplace**

Convertfile is a plugin listed in the Claude marketplace at claude.com/marketplace/plugins/convertfile. Its listing sums up the plugin in one sentence: "Convert a picture, a sound or a text file, and learn how any conversion goes in the Convertfile app." That sentence names two jobs. One is converting files of three kinds, which are pictures, sounds and text files. The other is explaining how a conversion goes in the Convertfile app.

Two fields on the listing describe who stands behind the plugin. The "Made by" field names the developer as "system operator". The "Developer tier" field reads Verified. The marketplace defines that tier in terms of identity: Verified plugins come from developers whose identity Anthropic has verified. For Convertfile, this means that Anthropic has verified the identity of the developer listed as "system operator".

Under the heading "What's included", the listing shows two components. The first shares the plugin's name, Convertfile, and connects to `mcp.convertfile.io`. The second is named `convertfile-conversions`. Because the name Convertfile is used for the plugin, for the connection inside it and for the app whose conversions the plugin explains, it helps to say which of the three is meant. The listing also carries an "Add to Claude" link, which opens in a new tab.